Is a redacted log safe to paste into a ticket without reading it? For the Anthropic Terraform provider, it isn't. An error message can contain a secret, and so can a field that nobody marked sensitive. What the provider does hide in logged API requests and responses is its own credentials, along with each field flagged as sensitive in the schema. Inspect the output for leftover secrets first. This applies to the provider's debug log, the one that `TF_LOG_PROVIDER=DEBUG` produces.